Retiring the setup token of a Claude Enterprise MCP tunnel begins in the cluster, by removing the stored copy, and an Owner's revocation is still required afterward. Upgrades and syncs keep working once the Secret is gone, so leave `certificates.setupTokenSecret` in the install's values. The stored copy is the `tunnel-setup` Secret, removed like this:

```bash
kubectl -n mcp-tunnel delete secret tunnel-setup
```